An automation consultant, Ingrid, has seen scheduled jobs fail in two ways: posting the same message twice, and marking work as delivered when the message never arrived. She checks any scheduled poster for both.

The Daily brief quickstart in anthropics/claude-quickstarts orders its final steps with these cases in view. Its instruction file, `agents/daily-brief/agent.md`, tells the agent to look for today's edition before posting. It then posts and reads Slack's response body, which has to contain `"ok": true` and a `ts` before the brief counts as posted. Only after that confirmation does the agent update its state: it moves the bookmarks, which record where each source was last read, adds lines to the ledger of items already reported, and writes the run record `runs/<date>.md`. Without the confirmation, those steps leave the bookmarks where they were.